**The `fallbacks` parameter in the Messages API**

`fallbacks` turns on server-side fallback, a beta feature that also needs the header `anthropic-beta: server-side-fallback-2026-06-01`. If Claude Fable 5's safety classifiers block the turn, the API retries it automatically with Opus 4.8 and annotates the response so the caller can see what happened. It works on the Claude API and Claude Platform on AWS.

```bash
curl https://api.anthropic.com/v1/messages \
  -H "x-api-key: $ANTHROPIC_API_KEY" \
  -H "anthropic-version: 2023-06-01" \
  -H "anthropic-beta: server-side-fallback-2026-06-01" \
  -H "content-type: application/json" \
  -d '{
    "model": "claude-fable-5",
    "max_tokens": 1024,
    "fallbacks": [
      { "model": "claude-opus-4-8" }
    ],
    "messages": [
      { "role": "user", "content": "Hello, world" }
    ]
  }'
```